Formatting sales reports, querying pipeline data, and updating CRM records might each begin as a separate Agent Skill: `formatting-sales-reports`, `querying-pipeline-data`, and `updating-crm-records`. Combining them is justified only if the combined Skill's evaluations match what the three achieved individually with Claude. Until that evidence exists, they stay separate. Once it does, they can be consolidated into a single Skill named `sales-operations`.